Closed, leading questions asked one fact at a time "build the box" around a witness, and this cross-examination style is meant for someone adverse or hostile. A neutral third party is approached differently, with a blend that often opens broadly to draw out the story and then narrows to closed questions on specifics. Both prescriptions come from the witness-posture step of `deposition-prep`, the deposition outline skill in the litigation-legal plugin of Anthropic's claude-for-legal repository.